**Can I just catch everything and retry when streamed tool JSON breaks?**

*Seems simplest: a blanket catch around my Claude SDK stream, then loop until it works. I'm using `eager_input_streaming`.*

Narrow it in two ways. Eager input streaming sends tool input unvalidated, so you do need a handler for JSON the SDK cannot parse at all; in Python that error is `ValueError`. Catch only that parse error. The SDK's typed API errors, such as `RateLimitError` and `AuthenticationError`, can pass through the same code and should be rethrown. A blanket catch would mistake an authentication or rate-limit failure for bad JSON and send it down the wrong recovery path.

Second, replace "until it works" with a fixed maximum number of retries. This applies to Python and TypeScript streams and to the loops of the beta tool runners.